If a meeting email names a date but no place, the notification in the Claude Agent SDK email agent demo has no "Location:" line at all. Each optional line is written in TypeScript with `&&`, as in ``details.date && `Date: ${details.date}` ``, so an absent field yields a falsy array entry. The chain `.filter(Boolean).join("\n")` then discards those entries and combines the others. Only the first line always appears, using `details.title || "Untitled"` as its text. This pattern for optional extracted fields comes from the Meeting Request Extractor listener, a script that runs on incoming email.